**Q: Am I right that the Data Analyst plugin's `/analyze` has Claude work out which data it needs, and what form the answer takes, before gathering anything?**

Yes. The first step of the `/analyze` skill in Anthropic's Data Analyst plugin is called "Understand the Question", and it comes before data gathering. In that step Claude is told to determine three things. One is the complexity level, meaning a quick answer, a full analysis or a formal report. Another is the data requirements: which tables, metrics, dimensions and time ranges are needed. The last is the output format, which can be a number, a table, a chart, a narrative or a combination of these.